**Worked example: a solo practitioner's profile**

Suppose a solo lawyer on the plaintiff side finishes the `cold-start-interview` skill of the litigation-legal plugin (GitHub repository anthropics/claude-for-legal), having shared four seed documents, the sample letters and briefs that the interview asks for. The skill directs Claude to build the practice profile, the plugin's record of her practice, as follows.

*Sections.* Her role is `solo`, so the profile covers caseload, fee structure, client expectations, statute-of-limitations (SOL) tracking, retainer or contingency, and office management. It also takes the firm-associate sections on case theory and seed brief, a prior brief that shows her writing style. The in-house sections on reserves, ASC 450, board memos and the settlement-authority ladder to the general counsel (GC) do not appear at all, even as placeholders, because they are not the right frame for a solo practice.

*Vocabulary.* Where the template says "ASC 450 reserves" or "board / audit committee memo", Claude either omits the section or translates it. "Board memo" becomes "client update letter". "Reserve methodology" becomes "case-value read" because she represents plaintiffs, whereas a defense-side solo would get "exposure read". Accounting-standard language stays out of her profile.

*Data flag.* Four is below the threshold of 10 seed documents, so a `> LIMITED DATA` note goes at the top, under the written-on date. The prescribed wording is:

> This practice profile was written from [N] seed documents and interview answers. Downstream skills will operate but outputs will be thinner until more exemplars are added. Re-run `/cold-start-interview --redo` after collecting more templates to sharpen calibration.

In her profile, `[N]` is replaced by four. Had she shared 10 or more documents, the condition for adding the note would not have been met.